`id`, `display_name` and `metadata` are read-only attributes of each vault returned in `items` by the `anthropic_beta_vaults` data source of the Anthropic Terraform provider. The `id` is a String holding the vault's unique ID, in the form `vlt_...`. The `display_name` is a String with the vault's human-readable name. The `metadata` attribute is a Map of String that contains arbitrary key-value metadata attached to the vault.

```hcl
data "anthropic_beta_vaults" "all" {}

output "names_by_id" {
  value = { for v in data.anthropic_beta_vaults.all.items : v.id => v.display_name }
}
```